Four months separated the proof of concept from early access, and five people made up the team. They worked with two Anthropic tools, Claude Code and the Claude Agent SDK. What they produced, as Anthropic's case study on the company describes, was the custom agent builder at Zendesk, through which Zendesk's customers create AI agents that run on Claude.